**The `messages` list for a PDF question (Claude Cookbook, Python)**

The `messages` list in the Claude Cookbook PDF notebook contains a single message with `"role"` set to `"user"`. Its `content` is a list of two blocks. The document block, carrying the base64-encoded PDF in `base64_string`, comes first. A text block holding the question in `prompt` comes second. This list is what the notebook passes to the Claude API through the Anthropic Python SDK.

```python
messages = [
    {
        "role": "user",
        "content": [
            {"type": "document", "source": {"type": "base64", "media_type": "application/pdf", "data": base64_string}},
            {"type": "text", "text": prompt}
        ]
    }
]
```